**A coworker told me to "attach the agenda resource" in Claude Code. Where do I even find it?**

Type `@` while writing your message. A resource is data, such as a document, that an MCP server offers, and Claude Code shows the server's resources in the `@` menu next to your files. Pick the agenda there and Claude Code attaches it to your message. Then write your request, for example "Book a room for each talk," and the agenda arrives along with it. If the resource was only just added, it may need one more step first: a new Claude Code session when the MCP server runs on your computer, or a deployment of the new code when it runs elsewhere.